The **Cowork** setting on Claude Enterprise plans affects Cowork tasks that ran on your computer. In the unified Claude experience, which merges chat and Claude Cowork into one conversation, those tasks need the setting turned on at two levels: for your role and for your organization. If an admin switches **Cowork** off at either level, the tasks still open, but only as read-only.